**Q: QA lead here. We're bumping a service from Claude Sonnet 5 to Claude Sonnet 5.5 next sprint. What should my regression tests target?**

Write one test for each of the five breaking changes that Claude Sonnet 5.5 brought to the Claude API:

1. Sending `thinking: {type: "disabled"}` returns a 400.
2. Forced `tool_choice`, which makes the model call a tool, returns a 400.
3. Thinking blocks are tied to the model and the conversation, so cover any path that replays saved ones.
4. Computer use on the Claude API and Google Cloud needs the `computer_toolset_20260801` toolset.
5. The advisor tool rejects Claude Opus 4.8, Claude Opus 4.7 and Claude Sonnet 5 as advisors.

For the first item, the replacement on Sonnet 5.5 is `thinking: {type: "between_tools"}` at effort `high` or below.